Tomás is hand-writing a typed client for his game studio's build server. One method attaches an uploaded asset list to an agent session, and he needs to know which headers to model as fields and which of them may be left empty.

The method wraps the Claude API's Add Session Resource endpoint, the beta Managed Agents call `POST /v1/sessions/{session_id}/resources`. It defines three headers, all marked optional. `anthropic-version` is a string. `anthropic-beta` is an array of `AnthropicBeta` values, so Tomás should model it as a list. `anthropic-workspace-id` is a string.

For sample values, Anthropic's example requests send `anthropic-version: 2026-10-21` and `anthropic-beta: managed-agents-2026-04-01`. The example for Claude Platform on AWS also sends `anthropic-workspace-id`, while the example for api.anthropic.com leaves that header out.